**Self-test: changing Claude API thinking settings at the right moment**

Thinking is Claude's reasoning, configured with the `thinking` parameter. Effort is the setting adjusted when more or less reasoning is wanted.

**1. A tutoring app lowers the top-level effort at turn ten, and prompt cache hits fall. Why?**
The top-level effort is included in the prompt that gets cached, so content cached under the old value can stop matching. `thinking.type` behaves the same way. Both should stay unchanged for the entire conversation, and per-message effort is the mechanism for varying effort while preserving the cache.

**2. An agent alters its thinking setting after a tool result, before the turn ends. The next response has no thinking and no error. Is something broken?**
The API can drop thinking for a request whose setting changed during a tool loop, and it does so silently. Waiting until the turn is over avoids the drop. A change to `thinking.type` between turns can still cost cache hits, as in question 1.

**3. A response ends with `stop_reason` `max_tokens`. Which setting changes?**
It depends on the reasoning. A request that needed it gets a higher `max_tokens`, and one that didn't gets lower effort.

**4. Thinking used the whole limit, leaving no answer. Must the reasoning start over?**
No. With Resumable Messages, another request lets Claude continue where that reasoning stopped.

**5. After `max_tokens` is raised, the SDK rejects the call. What now?**
Stream it, and gather the final message with the SDK's helper. SDKs can refuse non-streaming requests that could exceed 10 minutes.